**What a forced `tool_choice` does and does not guarantee**

`tool_choice` with type `tool` and a `name` guarantees that the Claude API response includes a call to the named tool. It does not prevent other tool calls in the same turn. In a Claude Cookbook run on Claude Haiku 5.5, `tool_choice={"type": "tool", "name": "print_sentiment_scores"}` met the tweet "I love my cats! I had four and just adopted 2 more! Guess how many I have now?" The model called `print_sentiment_scores` and, in parallel, `calculator` with `num1` 4 and `num2` 2. Claude Opus 5.5, Claude Sonnet 5.5 and Claude Fable 5.1 do not accept forcing and return a 400.